The security proxy in Anthropic-hosted Claude Code cloud sessions handles outbound network traffic from the session's virtual machine (VM). Traffic leaving the VM goes through this proxy for two purposes: logging and abuse prevention. This describes cloud sessions that Anthropic hosts, where shell commands and file edits run in Anthropic-managed virtual machines.